Checking a broken Zoom REST integration in sequence starts with authentication and ends with live test requests. The order runs: auth flow and endpoint; scope and account context; ID semantics; pagination and rate limits; webhook-driven workflows; quick probes. A fast decision tree follows as step seven, and a list of common integration mixups forms step eight. This sequence is the structure of the "REST API 5-Minute Preflight Runbook" shipped with the partner-built Zoom plugin in Anthropic's knowledge-work-plugins GitHub repository.